**An empty list has more than one cause**

Getting no IDs back after unlinking a Linked billing customer (Claude Platform OAuth, beta) does not tell you why. The connection may have ended earlier, or the ID that you sent may be unknown, and those are the two usual explanations. Settle it by checking the customer's link status on their user profile. A second attempt with `connection_id` is safe to send as well. The list in question is `revoked_connection_ids`, returned by `auth.claude.com/v1/oauth/revoke` to show which connections that particular request ended.